Two copies of the same record, one serialized by a Ruby service and one by a Kotlin service, come out with their keys in different orders at a library-catalog vendor. The developer wants to hash these records and check them against Anthropic's tamper-evident log, and asks which byte layout counts.

The records are Access Transparency events, and the log is the Access Transparency transparency log, a beta feature for eligible customers that is read through the Compliance API. Each event appended to the log becomes a leaf, an entry in its Merkle tree. Leaves use the JSON Canonicalization Scheme, specified in RFC 8785 (https://www.rfc-editor.org/rfc/rfc8785), so both services should canonicalize with an RFC 8785 implementation instead of their default serializers. A leaf entry also starts with a version byte that says which fields the leaf commits to, and one log can hold leaves of more than one version.